# Preflight checklist for worktree runs in Claude Code

Worktrees give Claude Code sessions separate working directories. Check these four points before starting a run that depends on them.

- **No symlinks on the worktree path.** Confirm that `.claude`, `.claude/worktrees` and the worktree directory are not symlinks. Claude Code refuses to create a worktree otherwise, and its error identifies the symlinked path; remove the link and retry. Before v2.1.212, creation followed a symlink committed at one of those paths and could create files outside the repository.

- **A readable `.git/config`.** In a git repository, `Could not read the repository git config to neutralize filter drivers` means Claude Code was unable to read that file. Its permissions are one possible cause. Fix the problem and retry.

- **Clean hook output and an existing directory.** A `WorktreeCreate` hook replaces git's creation logic and must print the directory it created. If it prints something else, or the directory is deleted after setup, Claude Code may be unable to enter the worktree at startup. It then prints an error naming the path and exits with code 1.

- **The right version for `/batch` without git.** Running `/batch` outside a git repository takes a `WorktreeCreate` hook and Claude Code v2.1.281 or later. Expect each `/batch` subagent to publish its change with the project's own version-control commands, and to report what it published when it can't open a pull request.